**Two routes for delivering skills**

Domain expertise packaged as skills can live in your codebase or be tied to the agent itself. With the codebase route, a Claude Managed Agents (beta) session mounts a GitHub repository via the `github_repository` resource, and the root `.claude/skills` directory is scanned at session start. With the agent route, the skills are attached by listing them in the agent's `skills` array.